One throttle wraps every outgoing call in a parcel locker company's export service. Adding desktop and terminal conversations with Claude, the developer has to decide which routes to call and which request counter they draw from.

The Compliance API offers Claude Enterprise organizations three read-only endpoints for local sessions, meaning sessions on users' machines:

```
GET /v1/compliance/apps/sessions/local
GET /v1/compliance/apps/sessions/local/{session_id}
GET /v1/compliance/apps/sessions/local/{session_id}/messages
```

In order, they list session metadata, retrieve one session's metadata, and return one session's transcript. Each needs a Compliance Access Key with the `read:compliance_user_data` scope; Admin API keys receive 403 Forbidden.

For throttling, charge these calls to the shared Compliance API rate limit and nothing else. The second request budget, which applies to the remote session endpoints for cloud sessions, does not cover them.